"Devices" is where a user chooses their computer when starting a Claude Cowork task in Claude Mobile. Claude asks before it uses a folder. The chosen computer must be awake and have Claude Desktop open. Team and Enterprise plans add a requirement: Computer access, also called Remote control, must be turned on for the organization. This is part of Cowork in the cloud, which organizations with the HIPAA configuration applied can't use.